**Q: I came across Anthropic's customer story on TELUS. What kind of company is TELUS, and what did it do with Claude?**

TELUS is a communications technology company headquartered in Canada. It serves 20 million global customers, and its business reaches beyond telecommunications into healthcare, agriculture, security and digital solutions.

According to Anthropic's customer story, TELUS integrated Claude, Anthropic's family of AI models, into the everyday workflows of its team members. The story describes this as a way to encourage experimentation, creativity and productivity across the organization. That integration took two main forms: developers worked with Claude in their coding tools, and staff in other departments built custom AI solutions on Fuel iX, the generative AI platform that TELUS developed itself.